A `.plugin` file is the packaged result of a plugin customize session in Claude, the session where Claude rewrites a plugin's skills for your team's tools and standards. You can send this file to teammates. They install it by going to the plugins page in Claude and selecting **Add › Upload plugin**.